**Does each task go into the system prompt?**

*My plan was to rewrite the agent's system prompt whenever I have a job for it, like "Review the auth module". That feels clumsy. Is it how Claude Managed Agents works in Go?*

A task for a session is sent to it as a user message event. In the Anthropic Go SDK, call `client.Beta.Sessions.Events.Send` with the context, `session.ID` and an `anthropic.BetaSessionEventSendParams` whose `Events` slice holds the message. It returns a result and an error.

```go
_, err = client.Beta.Sessions.Events.Send(ctx, session.ID, anthropic.BetaSessionEventSendParams{
    Events: []anthropic.BetaManagedAgentsEventParamsUnion{{
        OfUserMessage: &anthropic.BetaManagedAgentsUserMessageEventParams{
            Content: []anthropic.BetaManagedAgentsUserMessageEventParamsContentUnion{{
                OfText: &anthropic.BetaManagedAgentsTextBlockParam{
                    Text: "Review the auth module",
                },
            }},
        },
    }},
})
if err != nil {
    panic(err)
}
```

Changing the prompt with an agent update would create a new agent version each time. Open the session's event stream before sending, since it delivers only events that occur after it opens.